**Q: We did a rolling restart of our Claude Code self-hosted runners yesterday afternoon, and a couple of teammates said their sessions came back missing changes. I thought graceful shutdown waited for Claude to finish?**

By default it doesn't wait. The flag that controls the wait, `--drain-wait-sec`, defaults to `0`, so a restart cuts off any turn that's still running. The session then resumes on another runner without its unpushed work, which matches what your teammates described.

To let running turns finish before a rolling restart, change two things together. Set `--drain-wait-sec` to a positive value, and raise your stop timeout (`terminationGracePeriodSeconds` on Kubernetes, `stop_grace_period` on Docker Compose) so the supervisor doesn't kill the runner during the wait. Self-hosted environments are in public beta on Team and Enterprise plans.